**Adaptive thinking draws on the task budget**

Adaptive thinking lets Claude determine when and how much to use extended thinking. In a Claude Messages API loop that has a task budget (beta, `task-budgets-2026-03-13` header), thinking tokens are counted against that budget along with tool calls, tool results and output. As a result, on a supported model such as Claude Sonnet 5.6, adaptive thinking scales down as the budget depletes. The budget in question is the advisory token total set in `output_config.task_budget` for the full agentic loop.